**Claude Code agent proxy destinations and agent events**

A Claude Code agent proxy destination is a server to which a rule can send a session's allowed outbound requests in place of the host each request names. The Claude Compliance API feed `GET /v1/compliance/activities` records `ccr_agent_proxy_destination_created` when a destination is created and `ccr_agent_proxy_destination_deleted` when one is deleted. For Claude Code agents themselves, the feed records `ccr_agent_created` and `ccr_agent_deleted`.